**Which Claude apps were getting the new Enterprise page**

Web and desktop were the two Claude apps covered by a rollout to Enterprise plans that was under way as of Anthropic's changelog entry on December 7, 2026. The feature's default state is on. What was rolling out was the Plugins page, the single page for everything members add to Claude.